**Can MCP policy entries use environment variables?**

Our server binary lives in each person's home directory, so the path differs per user. Can a Claude Code allowlist entry handle that? We have some Windows machines too.

Yes. Before matching, Claude Code applies `${VAR}` and `${VAR:-default}` expansion to `serverCommand` and `serverUrl` values, on both the policy entry and the server's configured value. This entry matches a `.mcp.json` server whether it uses the same reference or the already expanded path:

```json
{ "serverCommand": ["${HOME}/bin/server"] }
```

For the Windows machines, refer to a variable that is actually set there, for example `${USERPROFILE}` in place of `${HOME}`. Keep in mind that the entry depends on the launching shell's value for the variable, so literal commands and URLs are the right choice for entries you rely on for enforcement.